### I finished the contract summarization example for Claude. Is there anything comparable on making the output explainable?

*My summaries read well now, but I want readers to be able to check them.*

Yes, the Claude Cookbook has a separate Citations recipe at https://platform.claude.com/cookbook/misc-using-citations, and it gives guidance on ensuring the accuracy and explainability of information. It complements the summarization recipe you already worked through, which shows in code how to summarize contracts with Claude. The topic matters for legal summaries because Claude can be prompted to include citations for the legal points it references, which makes the summarized information easier for legal professionals to review and verify.